Remove Workspace From Service Account (`DELETE /v1/organizations/service_accounts/{service_account_id}/workspaces/{workspace_id}`) is idempotent, meaning that repeating the request leaves the same result as sending it once. If the service account's membership in the workspace was already removed, the Claude API still answers with status 200. The status code therefore does not distinguish a call that removed the membership from one that found it already gone. Archived workspaces are a separate case and return 400.